Interest rates have moved, and a portfolio analyst at a family office has been asked whether the split between stocks and bonds still makes sense. He wants an outside manager's perspective on both asset classes and on how to put them together. The Capital Group plugin for Claude covers that ground. According to its Claude Marketplace listing, it provides Capital Group's insights into equities, fixed income, markets and economies, along with perspectives on portfolio construction, current events and emerging opportunities.

For this analyst, the relevant pieces are the equities and fixed income insights and the portfolio construction perspectives, with the views on current events as context for the rate move. The content is Capital Group's own investment thinking, delivered inside Claude, and using the plugin requires a Capital Group Capital Ideas Pro account.